A bug ticket at a recruiting platform reads: "Claude quit halfway." The agent had started two slow jobs, a résumé ranking and an interview schedule search. When the ranking came back, Claude summarized it for the recruiter and called no tool, although the schedule search was unfinished.

Nothing is broken. With async tools on the Claude Messages API, a slow call is first answered with a `tool_result` marked `status: "running"`, and its real result is sent later. While a call runs, Claude can end its turn for ordinary reasons, such as reporting on one call while another runs, or answering the user. The response has `stop_reason` `end_turn` and no tool call, and it is a normal part of the conversation.

The platform should show Claude's summary, avoid logging an error, and keep its loop alive. Once the schedule search finishes, its result goes to Claude in a new `user` message.